**Q: Can Claude Code's OpenTelemetry output tell me which slash commands people run and what effort level each request used?**

Both kinds of data were added in Claude Code 2.1.117 (April 22, 2026).

For slash commands, `user_prompt` events gained the `command_name` and `command_source` fields. Names of custom commands and MCP commands were redacted unless `OTEL_LOG_TOOL_DETAILS=1` was set, so a dashboard that needs those names needs that variable:

```bash
export OTEL_LOG_TOOL_DETAILS=1
```

For effort, the release added an `effort` attribute to `cost.usage`, `token.usage`, `api_request` and `api_error`. The attribute was included only when the model supports effort levels.